A bookkeeper at a small agency sees that the organization's charges now go to a different card, and that the card she saved earlier is gone. She asks a developer to find out when each thing happened.

The developer can query the Compliance API, which records payment method changes with two activity types. `payment_method_removed` means that a saved payment method was removed from the organization. `payment_method_updated` means that the organization's default payment method was updated.

```
GET /v1/compliance/activities?activity_types[]=payment_method_removed&activity_types[]=payment_method_updated
```

Each activity carries an `actor` and optional `id`, `created_at`, `organization_id` and `organization_uuid` fields, so `actor` and `created_at` give the who and the when. A page can hold fewer than `limit` activities while `has_more` is `true`, so the developer keeps paging until `has_more` is `false`.